**`sandbox.network.httpProxyPort` in Claude Code**

`sandbox.network.httpProxyPort` is a Claude Code setting that points the sandbox at an HTTP proxy you run yourself, in place of the proxy Claude Code starts. Organizations use it to inspect HTTPS traffic, enforce filtering rules of their own, or log requests. Once the key is set, filtering becomes your proxy's job: Claude Code no longer applies its domain lists or its network prompts to the traffic sent there.

```json
{
  "sandbox": {
    "network": {
      "httpProxyPort": 8080
    }
  }
}
```